**`main.log` and the `sessionStatusLine` search term**

`main.log`, in the logs directory on a user's device, is the file to check when the status line is missing in Claude Desktop on third-party (3P). The status line is one line of an organization's own text above the message box, printed by a program that the `sessionStatusLine` key points to. Searching `main.log` for `sessionStatusLine` brings up the entries about that key and its program. These entries never include what the program printed, so they can't show its output. The feature requires Claude Desktop 4.4212.0 or later.